**Claude Opus 5.5 system card: an anthropic.com document**

Anthropic's system card for Claude Opus 5.5 presents the model's safety evaluations and the deployment decisions made about it. Unlike the Pricing or Model deprecations pages, which sit on platform.claude.com, the card is hosted on anthropic.com. Its URL is https://www.anthropic.com/claude-opus-5-5-system-card. The card is specific to Claude Opus 5.5, the model whose Claude API ID is `claude-opus-5-5`.